**How do I make plugins in my Claude Code marketplace look good and be easy to find?**

Right now users see bare slugs. Would putting keywords in `metadata` help search?

**Answer:** It wouldn't. An entry's `metadata` object in `marketplace.json` is free-form space for your own fields, and Claude Code doesn't read it. Use these entry fields instead:

- `displayName`: a human-readable name shown in the UI. If neither the entry nor the plugin's `plugin.json` sets one, users see the plugin's `name`.
- `description`: text shown in `/plugin` listings and details.
- `category`: a free-form string for organizing the catalog.
- `tags`: a free-form array of strings for search.
- `relevance`: an object of signals that tell Claude Code when to suggest the plugin.

Your search keywords belong in `tags`.